Someone with an individual Claude account who wants their own copy of past conversations, account user data, and the voice recordings they shared with Anthropic can get all three through a data export. The feature is open to Free, Pro, Max, and Ultra users. Anyone hoping to recover original uploaded files this way will not find them, because the export leaves them out. For now, a saved Personal Finance dashboard is left out as well.